The `matters/_README.md` file of the `litigation-legal` plugin, in the anthropics/claude-for-legal repository, sets a rule for closed matters: they stay in the `matters/` folder and should not be deleted. The README gives its reason in one line, describing closed matters as "the training set for portfolio judgment." The folder therefore holds finished matters next to active ones.